### Field list for the two custom tool replies

*I'm writing typed models for the events our Python service sends to Claude Managed Agents. What are the shapes of a confirmation and a custom tool result, and do they reference different IDs?*

The key names differ, but for a custom tool call the value is the same. A `user.tool_confirmation` has `type`, `tool_use_id` and `result`, where `result` is `"allow"` or `"deny"`. A `user.custom_tool_result` has `type`, `custom_tool_use_id` and `content`. Fill either ID field with the `id` of the `agent.custom_tool_use` event you are answering, which looks like `sevt_abc123`.

```python
{"type": "user.tool_confirmation", "tool_use_id": "sevt_abc123", "result": "allow"}

{"type": "user.custom_tool_result", "custom_tool_use_id": "sevt_abc123",
 "content": [{"type": "text", "text": "All 42 tests passed."}]}
```

Both are sent with `client.beta.sessions.events.send`, in its `events` list.